# Worked Example: Building Canopy Phase by Phase

This example follows the agent in Anthropic's `riv2025-long-horizon-coding-agent-demo`, an archived and unmaintained repository from the AWS re:Invent 2025 demo, as it builds the app named Canopy from an approved GitHub issue.

**Choosing the prompts.** The operator sets the `PROJECT_NAME` environment variable. A project is a named set of prompts under `prompts/{project-name}/`, and `canopy` is the only one that exists, so the prompts come from `prompts/canopy/`. The one file that any project must contain is `BUILD_PLAN.md`.

**Phase 2a.** The system prompt orders the work in phases. With the monorepo set up in Phase 1, the agent writes the CDK stack and stub handlers.

**The wait.** The agent now depends on CI/CD. After the CDK deploy succeeds, the `deploy-infrastructure.yml` workflow writes deploy-state, a JSON blob in the AWS SSM parameter `/claude-code/infra/deploy-state`. It contains `ApiUrl`, `FrontendBucketName`, `DistributionId` and `status`. Polling this parameter is how the agent knows that its infrastructure is ready.

**Phases 2b and 3.** The agent implements the full handlers in Phase 2b and builds the frontend in Phase 3, with test verification following in Phase 4. Completing a phase is the incentive that drives the agent, as opposed to instructions alone. The repository's onboarding guide calls this idea, "incentives over instructions", the most important design lesson in the codebase.

**Signing off.** To end the build, the agent outputs "🎉 implementation complete". The session manager `claude_code.py` detects the phrase, after which the orchestrator `bedrock_entrypoint.py` posts to the GitHub issue, marks it complete and closes it.